An integrations consultant has two vendors that disagree about where a key belongs: one expects it in a request header, the other inside the JSON payload. Anthropic's road trip planner quickstart for Claude Managed Agents faces exactly this case. Its `agents/setup.sh` provisions two credentials of the same type in the same vault, with opposite `injection_location` values. That field sets where a placeholder may be replaced by the real secret, and each value is hardcoded to the location its vendor documents:

| secret | host | injected in |
|---|---|---|
| `NATIONAL_PARK_SERVICE_API_KEY` | `developer.nps.gov` | header (`X-Api-Key`) |
| `WINDY_API_KEY` | `api.windy.com` | body (`"key": ...`) |

The National Park Service key goes in the header and the Windy key goes in the body. The model never sees either value.